**Import map for three common Managed Agents event tasks in Java**

A Java file that works with Managed Agents session events (all under `client.beta().sessions().events()`) needs different imports depending on the task. The examples assume that `client` and `session` already exist.

| Task | Imports |
|---|---|
| Poll events and print them | none for the loop shown below |
| Read an event's `id` | `com.anthropic.core.JsonValue`, `java.util.Map`, `java.util.Optional` |
| Return a custom tool result | `com.anthropic.models.beta.sessions.events.BetaManagedAgentsUserCustomToolResultEventParams`, `com.anthropic.models.beta.sessions.events.EventSendParams` |

**Polling.** A for-each loop over the auto-pager visits the session's events, and `event.type()` labels each one:

```java
for (var event : client.beta().sessions().events().list(session.id()).autoPager()) {
    System.out.println(event.type() + ": " + event);
}
```

**Reading the id.** The `id` field is shared across event variants and is taken from the raw `_json()` value, which explains the three extra types:

```java
Optional<Map<String, JsonValue>> obj = event._json().orElseThrow().asObject();
var id = obj.orElseThrow().get("id").asStringOrThrow();
```

**Returning a custom tool result.** A custom tool is one that your code executes for the agent. Its output is built with the first class, wrapped by `EventSendParams`, and sent to the session:

```java
client.beta().sessions().events().send(session.id(), EventSendParams.builder()
    .addEvent(BetaManagedAgentsUserCustomToolResultEventParams.builder()
        .customToolUseId("sevt_abc123") // the agent.custom_tool_use event's id
        .addTextContent("All 42 tests passed.")
        .build())
    .build());
```

This last snippet must not run unconditionally. Inspect the call's `evaluated_permission` beforehand. When it is `ask`, confirm the call and only then run the tool. When it is `deny`, do not run the tool and do not send a result.